Lunch rush at a food-truck fleet exposes a lag: one truck's agent writes "out of brisket" in the shared notes, and the dispatch agent recommends brisket a few seconds later. Both are Claude Managed Agents sessions in self-hosted sandboxes attached to the same memory store, a set of files persisted by Anthropic. On self-hosted environments, each session's `EnvironmentWorker` (the SDK worker) holds a downloaded copy and syncs it on an interval, 15 s by default. A write reaches another running session only after both sessions have synced, typically well under a minute. Cloud sessions, where Anthropic mounts a live filesystem, see each other's changes almost immediately. The fleet can move these sessions to an environment with `config.type: "cloud"`, or shorten the sync interval toward its 5 s minimum, which narrows the stale window at the cost of more memory-store requests.